The privacy-legal plugin in anthropics/claude-for-legal maintains three things, according to the orientation that its cold-start-interview skill has Claude give the user. The first is a practice profile holding the data processing agreement (DPA) playbook, the privacy impact assessment (PIA) house style and the regulatory footprint. The second is a processing-activity register, and the third is a set of per-activity PIAs and DPA reviews. The setup interview writes the user's practice into a plain-text file that the plugin reads from every time, and each answer can be changed later.